**Q: Thinking blocks + tool loop + prompt cache on the Claude API. Do the blocks get cached or not?**

They do. Thinking blocks go into the cache along with the tool results that come after them. Consider the opening of a turn:

```text
User:      What's the weather in Paris?
Assistant: [thinking] [tool_use: get_weather]
User:      [tool_result: 20°C, sunny]
```

The `[thinking]` block here is cached together with the `tool_result` below it. That matters because thinking from earlier requests of a turn stays in context on every model and is billed as input.

Watch out for changing the `thinking` setting between a tool call and its result. That makes cached messages miss, and the API serves that request with thinking off, without an error. Change `thinking` only after the turn finishes.